Rosa runs a landscaping company and spends every Friday afternoon doing the same chore by hand: pulling the week's job list, checking it against invoices and drafting reminders. She would like to ask for it by name, or have it happen without her.

Anthropic's Small Business plugin includes a skill for this, `build-agent`, found at `small-business/skills/build-agent/SKILL.md` in the GitHub repository anthropics/knowledge-work-plugins. It turns a task the owner keeps doing by hand into a named, reusable skill that she can trigger by name or put on a schedule. The skill has Claude watch her do the task once or listen to her describe it, work out what varies and what stays fixed, and write the new skill with approval checkpoints in the right places. It then registers the skill with the plugin's router, which understands plain English, and shares it with the team.